A sales analyst at a software reseller needs to pull a list of accounts from Salesforce but has never learned the query language. He also suspects that many customers were entered twice.

The sf-data skill, part of the Cirra AI Salesforce Admin plugin in the Claude marketplace, addresses both problems. Its listing describes it as a "Salesforce data and SOQL expert". The skill executes SOQL queries supplied either in natural language or as raw SOQL, so the analyst can state his request in ordinary words, while a colleague who knows SOQL can provide the query itself. It also builds optimized queries with selectivity analysis.

The skill changes data as well as reading it. It can insert, update, upsert and delete records, and it merges duplicate groups, which is the function relevant to his double-entered customers.